Ten quiet minutes can cost a client its connection to a self-hosted Claude Managed Agents session, even though the agent is busy the whole time. The server is allowed to close the connection when no events have been sent for that long. Python code that only iterates with `for event in stream` won't open a new one by itself, so reconnecting is logic you add. The connection affected is the session event stream from `client.beta.sessions.events.stream(session_id)`.